# Runbook: replacing a self-hosted worker while sessions are active

**Scope:** Claude Managed Agents (beta on the Claude API), self-hosted sandboxes, Python `EnvironmentWorker`, sessions with memory stores.

**Risk.** The agent's `write` and `edit` tools change a local copy of each memory, and the store receives the change only when the worker uploads it. How the old process exits decides what survives.

**Before the deploy.** Confirm that `/workspace` exists and that the program handles `SIGINT` and `SIGTERM` by cancelling the worker's task. This version also syncs at most every 10 seconds and logs deletions without performing them:

```python
import asyncio
import contextlib
import os
import signal
from anthropic import AsyncAnthropic
from anthropic.lib.environments import EnvironmentWorker


async def main() -> None:
    environment_key = os.environ["ANTHROPIC_ENVIRONMENT_KEY"]
    environment_id = os.environ["ANTHROPIC_ENVIRONMENT_ID"]
    async with AsyncAnthropic(auth_token=environment_key) as client:
        worker = EnvironmentWorker(
            client,
            environment_id=environment_id,
            environment_key=environment_key,
            workdir="/workspace",
            memory_sync_interval=10,
            memory_sync_deletions="log_only",
        )
        task = asyncio.create_task(worker.run())
        loop = asyncio.get_running_loop()
        for signum in (signal.SIGINT, signal.SIGTERM):
            loop.add_signal_handler(signum, task.cancel)
        with contextlib.suppress(asyncio.CancelledError):
            await task


asyncio.run(main())
```

**Option 1: let sessions finish.** A final sync runs when a session ends or has sat idle for the worker's idle limit, which is 60 seconds unless you change it. Allow up to 60 seconds for that sync. Whatever has not been uploaded when the time runs out is lost.

**Option 2: stop gracefully mid-session.** New and changed files are uploaded and the store directories are removed. Deletions are not sent, so a memory that the agent removed locally stays in the store unless an earlier sync already deleted it there. Stopping the session's work item has the same effect.

**Avoid: killing the process.** No teardown runs, unsynced edits disappear, and the store directories remain on disk. A worker that later finds anything at a store's path fails the work item.